A quality inspector reviewing an intake record notices that a feature carries ±0.005 in, although the print shows no callout beside that feature. She suspects someone guessed the number.

In the `customer-inquiry-intake` skill of Anthropic's Claude for Manufacturing plugin, this can be legitimate. The skill forbids inferring a tolerance, but a stated general tolerance is not an inference. If "Unspecified tolerances ±0.005 in" is printed on the drawing, applying it to a feature with no callout counts as reading the drawing. The entry is recorded as

```
reading_basis: general_note
```

with the note cited beside the feature, so the inspector can check for that marker and citation. What the skill never allows is a tolerance taken from the feature type or from what is typical, where the drawing states none.